Cash-flow-snapshot, the cash forecasting skill in Anthropic's small-business plugin, tells Claude to show the forecast in its chat summary as a markdown table and not inside a fenced code block. The skill gives a rendering reason: the chat surface renders markdown tables, while a fenced block shows up as raw monospace text. The table in question holds the 30-, 60- and 90-day net figures in Expected, Low and High columns.